The built-in starting permission mode is what Claude Code falls back to when nothing else selects a mode. For sessions in a terminal or through the VS Code extension, it is `auto` with v2.1.283 or later. Earlier versions use `auto` only on Pro, Max, Ultra, or Team plans in sessions that fetch feature flags, and `default` (Manual) otherwise. Exceptions take priority: `claude -p` runs, Agent SDK runs, sessions where a settings file sets `disableAutoMode` to `"disable"`, and eligible sessions under the HIPAA configuration on v2.1.285 through v2.1.325 default to Manual.